Two colleagues at a software startup work differently. The budget manager builds everything in a spreadsheet and rarely leaves it, while the head of operations prefers to type questions to Claude and read the answers. Before they add a finance plugin, they want to know whether it serves both of them or only one.

Aleph, which connects Claude to a user's live finance data, covers both settings. Its Claude Marketplace listing states: "Works in Claude and Claude for Excel." The head of operations can use it in Claude, and the budget manager can use it in Claude for Excel. The listing describes one set of uses for the plugin, which includes asking questions in plain language, building reports and running analysis.